Fatima, a network engineer, is asked which address the company's Claude apps gateway will call for Amazon Bedrock's Mantle endpoint. She searches `gateway.yaml` for a URL and finds only a region.

The region is what determines the address. A `mantle` upstream requires `region`, and the gateway derives the endpoint from it as `https://bedrock-mantle.<region>.api.aws/anthropic`. For the upstream below, that is `https://bedrock-mantle.us-east-1.api.aws/anthropic`:

```yaml
upstreams:
  - provider: mantle
    region: us-east-1
    models: [claude-opus-4-7, claude-haiku-4-5]
    auth: {}
```

If Fatima needs the traffic to go to a different address, the optional `base_url` field overrides the derived endpoint. The override must keep the `/anthropic` path at the end. The `mantle` provider requires Claude Code v2.1.283 or later on every gateway replica.